admin.claude.com hosts the page for managing keys under Centralized Management, meaning admin keys that work across all organizations under a parent organization. Open **Identity and access** and go to the API keys page, or visit https://admin.claude.com/api-keys directly. Creating and deleting these keys both happen there. The parent organization must be enrolled in Centralized Management and include a Claude Enterprise organization before such a key can be created.